**Break or continue: status and error events in a Rust Managed Agents loop**

Four situations test the exit logic of a client reading a Claude Managed Agents (beta) stream:

- The session terminated: break.
- It went idle for a reason other than `"requires_action"`: break.
- It went idle with `"requires_action"`: keep reading.
- It reported an error: log it and keep reading, since giving up is announced by a later idle or terminated event.

The matching variants are `SessionStatusTerminated`, `SessionStatusIdle` (checked through `stop_reason.kind()`) and `SessionError` (logged through `event.error`).

```rust
// Event = BetaManagedAgentsStreamSessionEvents
match event {
    Event::SessionStatusTerminated(_) => break,
    Event::SessionStatusIdle(idle) if idle.stop_reason.kind() != "requires_action" => break,
    Event::SessionError(event) => eprintln!("{:?}", event.error),
    _ => {}
}
```